The Webex Meetings plugin, according to its Claude marketplace listing, streamlines meeting management. Three capabilities are named as the means: automated scheduling, transcript access, and recaps. The listing's exact wording is "Streamline meeting management with automated scheduling, transcript access, and recaps." This description is the listing's own claim about what the plugin does once added to Claude.